**`agent_toolset_20260401`: restricting its two web tools**

`agent_toolset_20260401` is the built-in toolset of Claude Managed Agents (beta), and its `configs` array holds per-tool settings. Two entries there, `web_search` and `web_fetch`, take more than an on or off switch. They also accept domain lists, a cap on fetched content and a search location, so the tools can stay enabled with tighter limits. On Amazon Bedrock, neither the web fetch tool nor the web search tool is available.